**Q: I've got a local skill and an MCP server's skill with the same name. My dictionary is keyed by name, so one overwrites the other. Should the newer one just win?**

Neither should be dropped. The non-normative host sketch in SEP-2640 (MCP Skills Extension, created 2026-04-23) keys the skill registry by skill identity, meaning the origin and the `SKILL.md` URI taken together, and never by name. Names can collide between different origins and also within a single one. When that happens, the registry keeps both entries and qualifies the colliding names for display, so they can be told apart. Loading goes through the identity, so a name collision has no effect on how either skill gets loaded. Change your dictionary's key to the pair of origin and URI.